**Q: Same data, same Python code, and Claude prompt caching still misses now and then. No timestamps anywhere. Ideas?**

Look at how you serialize the data that goes into the prompt. Claude's cache compares the exact bytes of the prefix, meaning everything up to a `cache_control` breakpoint, so equal data written in a different order counts as a different prompt.

Two Python patterns are the usual suspects. One is calling `json.dumps` on a dictionary without sorting its keys, and the other is iterating over a `set` while building prompt text. Both are non-deterministic serialization and can change the prefix bytes between requests.

```python
json.dumps(d)                  # key order may differ
json.dumps(d, sort_keys=True)  # deterministic key order
```

For a `set`, put the elements into a fixed order before writing them into the prompt.